**A teammate insists that accepted risks in claude.ai Security posture are permanent unless you set a reminder date. I remember the opposite. Who's right?**

You are. An accepted risk is one kind of attestation, a person's recorded statement about a control, and Security posture makes attestations time-limited by default. On save, the attestation receives an end date that falls 90 days after the save, and it stops being in effect when that date (`review_date`) arrives.

Having no end date is the opt-in case: it happens only when the person saving the attestation chooses to save it without one. Even then it isn't guaranteed to last. Someone can clear or change it, and on an automatic or information-only control it ends when the current value changes.